SEP-2577 "Deprecate Roots, Sampling, and Logging" is a Standards Track Specification Enhancement Proposal (SEP) for the Model Context Protocol (MCP), created 2026-04-14 and now Final. Three days later, on 2026-04-17, SEP-2596 "Specification Feature Lifecycle and Deprecation Policy" was created as a Process proposal, and it is Final as well. Sampling also has an earlier Final Standards Track proposal: SEP-1577 "Sampling With Tools", created 2025-09-30.